To keep a novel-editing companion responsive, its developer wrote code that chops the oldest message off the history before each Claude API call. Sessions spanning many chapters still feel sluggish, since client-side trimming on every turn restarts the prompt cache every turn.

Context editing suits this better. It clears older content of a long conversation on the server, and the cache restarts only when a clear happens, at the point of the clear. Each clear still carries that restart, so it should remove enough at once to make the restart worth it; many small clears forfeit cached work for little gain.

Cleared content is also material the model no longer sees. The developer should check recall on an eval, for example by asking about a character detail established in early chapters after a clear has taken place.